Claude for Law School Clinics is the `legal-clinic` plugin in Anthropic's claude-for-legal GitHub repository. Its README advises: "Connect a research tool first — the citation guardrails depend on it." A research tool is not strictly required, and the plugin works either way. Running without one has two visible effects: every citation carries the tag `[verify]`, and the reviewer note placed above each deliverable records that sources weren't verified. With a research tool connected, the plugin does more of the verification on the user's behalf.